Between incubations and centrifuge spins, Priya, a graduate student in microbiology, gets many small gaps in her day and almost no free hours. She has abandoned long video lectures before because she could never sit through one, and she learns better by doing than by watching.

The Claude Academy course AI Fluency for Scientists (beta) is cut into pieces that fit those gaps. Every lesson takes between 2 and 7 minutes, so a ten-minute wait is enough for even the longest one. Most of the lessons are hands-on exercises in Claude, so Priya should have Claude open when she starts one and expect to try things herself. The full course is 40 lessons and about 3 hours.